**I was going to point my liveness probe at `/readyz` on the Agent Proxy pod. That's the usual health check, right?**

No. For the Claude Code self-hosted Agent Proxy in Kubernetes, `/readyz` belongs in a readiness probe, not a liveness probe. The example Deployment calls it with `httpGet` on port 8081 and allows five seconds for an answer:

```yaml
readinessProbe:
  httpGet:
    path: /readyz
    port: 8081
  timeoutSeconds: 5
```

Port 8081 is the proxy's health listener, and probes reach it when the container sets `SELF_HOSTED_AGENT_PROXY_HEALTH_ADDR` to `:8081`. With `/readyz` as the readiness probe, also check the Service in front of the pod: set its `publishNotReadyAddresses` field to `true` for one replica, and omit the field when you run several.